When Claude Code 2.1.251 decides which model a subagent uses, an explicit per-spawn model and an agent definition's `model:` both win over the general subagent setting. That setting now supplies only the default, whereas earlier versions let it override everything else. Its name is `CLAUDE_CODE_SUBAGENT_MODEL`, and version 2.1.251 is the release that turned it from an override into a default.